`/capture` is the Unpaid Intern command for logging a commitment. Unpaid Intern is a Claude marketplace plugin that, by its listing's account, keeps work in plain files the user owns. The listing says `/capture` logs one commitment together with four details: its owner, its date, its deliverable and its source.